# Decision guide: four ways to repeat a finance request in Claude

You asked Claude for variance commentary, it worked, and the job returns next month. Which way of repeating it fits depends on your settings, your plan and how your team treats the data.

**Are skills available to you?** A skill is a saved procedure that you run by typing `/` and its name. If skills are off for you, the fallback is simple: keep the first message that you sent and send it again.

**Do you need the same request for other cost centers?** Save it as a skill. In the chat where the request worked, tell Claude: "Save this request as a skill called variance-commentary. It should ask which cost center, month, and export to use, and keep the rest of this request as it is. It should not send or post anything." Save the result once Claude is done.

**Should it run without you?** Claude's scheduled tasks handle work on a regular cadence, such as commentary or a flash report. They run unattended, and Claude's safety guidance is not to schedule anything that accesses sensitive files.

| How your team treats the export | What to do |
|---|---|
| Not sensitive | Schedule the skill, and check every draft against its export before sharing |
| Sensitive | Run `/variance-commentary` yourself after close |

**Do colleagues need it?** Share the skill, for instance with financial planning and analysis (FP&A), so that analysts run your process on their own cost centers and receive commentary in one format. Sharing works on Team and Enterprise plans unless your organization has it off. Recipients can turn the skill on and run it, but they can't modify it.